A developer at an advisory firm is reading through how client holdings get sent to the firm's risk platform, and wants to know what shape the data takes and whether dollar amounts and percentages can be mixed.

The `/pre-meeting` skill of Claude for Financial Advisors, a plugin from Anthropic, tells Claude to build the portfolio payload as the analytics platform's own tool documents it. Three rules apply. Positions are identified by 9-character CUSIP. Weights are fractions that sum to 1.0, set against a per-account value, so an account split evenly between two funds carries weights of 0.5 and 0.5. Within one account, Claude supplies either weights or market values, never both. The platform in question is the portfolio analytics source, for example BlackRock Advisor Center.